**Q: What's the syntax for asking for the 1M-context version of a model in Claude Code? Can I use it with short names like `opus`?**

Append the `[1m]` suffix to either a full model name or an alias:

```text
# Full model name
/model claude-opus-4-6[1m]
/model claude-sonnet-4-6[1m]

# Alias
/model opus[1m]
```

With an alias, the suffix applies to whichever model the alias resolves to. `opus[1m]` has no effect when `opus` already resolves to Opus 4.7 or later, since those versions have a native 1 million token window. The suffix matters for Opus 4.6 and Sonnet 4.6, which reach 1M only through their `[1m]` variant. Access to that variant depends on your plan: Sonnet 4.6 needs usage credits on every subscription plan, and Opus 4.6 needs them on Pro.